**My cleanup script treats any 404 as fatal. Is that right for retried DELETE calls on plugins and installation settings?**

It's too strict. The Plugins API for Claude Enterprise has two such calls:

```
DELETE /v1/organizations/plugins/{plugin_id}
DELETE /v1/organizations/plugins/{plugin_id}/installation_settings/{target}
```

The first deletes a plugin, and the second removes a setting for who can use it. A first attempt that ends in a `500`, a `503`, or a lost response may still have gone through. If it did, the repeat returns `404`. Count that `404` as success, provided the IDs in the request are right. The condition matters because `404` is also the ordinary response for a resource that isn't found.